Logs from an astronomy club's observing assistant are a mixed bag: some requests specify thinking as `enabled`, some as `between_tools`, some as `disabled`, and many have no `thinking` key. The volunteer developer wants one replay script that measures how many earlier thinking blocks the Claude API drops under preserved thinking, its check that replayed reasoning still matches the conversation.

Normalize the thinking type. Rewrite `enabled`, `between_tools` and `disabled` to `adaptive`, and give keyless requests `{"type": "adaptive"}`. On Claude Fable 5.2, a request without the key already runs as adaptive. The thinking configuration is outside the compared prefix, so the verdict is unaffected.

Under the beta header `thinking-binding-controls-2026-08-01`, every replay then sends:

```json
"thinking": {"type": "adaptive", "block_binding": {"prefix_mismatch_behavior": "drop_block"}}
```

Leave `system`, `tools` and `messages` exactly as logged.